Two separate waiting routines sit in a rail operator's release script: one for the first upload of its timetable-notes plugin and one for later builds. They use different delays, and neither ever gives up.

One routine is enough, because a Plugins API pipeline (Claude Enterprise) checks a content scan identically during setup and for each new build. It reads the version:

```
GET /v1/organizations/plugins/{plugin_id}/versions/{version}
```

A `content_scan` of `null` means that the version wasn't scanned, so there is nothing to wait for. Otherwise the script repeats the read every 30 seconds until `content_scan.status` is no longer `processing`. Scans mostly complete in about 1–2 minutes. The API itself sets no time limit, so the routine needs its own cutoff, such as 15 minutes.